**Q: I can't find the permission mode menu in Claude for Outlook anymore. Does that mean the mode I picked earlier has been wiped?**

No, it's overridden but still saved. The permission mode menu normally sits in the row with the + button at the message box. When it's hidden, your administrator's settings are keeping Claude asking before it makes edits.

Whatever mode was chosen earlier on that device remains stored underneath. It takes effect again in two cases: when someone who isn't covered by those administrator settings uses the add-in on the device, or when the administrator removes the settings. Deleting the add-in's data on the device clears the saved mode, but it also deletes chat history, memory notes, uploaded skills, connector registrations, and settings for every Claude for M365 add-in sharing that storage.